**Timeline of a connection request in Claude for Manufacturing**

This sequence follows the instructions in the custom-connector skill of Anthropic's Claude for Manufacturing plugin, from the first check to a connected system.

**Before any building.** Claude works down the access ladder: vendor MCP first, then community MCP, documented API, database access, Zapier and export, reading `reference/access-ladder.md` for the detail. The order matters because, according to the skill, something already exists most of the time.

**On reaching Tier 2.** Telling the user that a community MCP might exist and is worth ten minutes of their time counts as skipping the rung. Claude runs the search and reports what came back, marked community and unverified, or says the rung was not checked and why when the session has no search tool.

**In that same turn.** A tier is chosen with reasons, either Tier 2 found and reviewed or Tier 3 (a scoped API wrapper) because nothing at Tier 2 was found or fit. Leaving the Tier-2-versus-3 call to the user is not a landing.

**In the planning reply.** Claude asks three first questions and labels each with its respondent. The ERP administrator might be asked about version, hosting and whether the licence includes API access; the MES developer about where the data lives and whether hours are measured or backflushed; the person asking about what the data is for and how fresh it must be.

**When the request turns to action.** The decision-first layout is for planning only. Requests to set up, build, map files, test, register or verify are answered in full in the reply, including any requested field mapping, transforms and test results.

**After connection.** The `onboarding` skill's reconfigure records the system's `### Systems` line in the plant profile as `live (custom)`, so skills reading "CMMS connector live" or "CAD connector live" take their live path.